**Default export intervals for Agent SDK telemetry**

The export interval is how often the Claude Code CLI sends a batch of OpenTelemetry data to your collector when the Claude Agent SDK runs it. The default depends on the signal:

| Signal | Default interval |
| - | - |
| Metrics | 60 seconds |
| Traces (beta) | 5 seconds |
| Logs | 5 seconds |

Metrics therefore wait much longer between exports than the other two signals do, unless you override the intervals through environment variables.